# FAQ: agent versions in Claude Managed Agents

Claude Managed Agents (beta, header `managed-agents-2026-04-01`) stores each agent as a versioned configuration: a model such as `claude-opus-5-6`, a system prompt, tools, MCP servers and skills. Some agent behavior differs on Amazon Bedrock.

**Which lifecycle operations does an agent have?**
There are three. Update generates a new version when the configuration changes. List versions returns the full history. Archive makes the agent read-only, after which new sessions cannot reference it while existing sessions continue to run.

**Does every update call add a version?**
No. The API compares the result with the current version, and if nothing would differ, it creates no version and returns the existing one. A stale `version` field is still an error: a mismatch returns a 409 even when the fields you send equal the stored values.

**How can I see what versions exist and when they were written?**
List them. The results come in pages, and the SDK can fetch all of them for you. In the Python SDK, with `client` as the SDK client and `agent` as the agent object:

```python
for version in client.beta.agents.versions.list(agent.id):
    print(f"Version {version.version}: {version.updated_at.isoformat()}")
```

**Another agent delegates to mine. Which version does it use?**
An agent names its delegates in the `predefined_agents` list under `subagents` or `workflows` in its `multiagent` block. The referenced version is fixed when that listing agent is created, and it is set again each time an update to the listing agent includes the list.

**What if the reference has no `version`?**
It resolves to whichever version is latest at that moment and stays there. Leaving `version` out of a reference does not make it track later releases.